Claude Sonnet 4.5 was marked as deprecated in Anthropic's changelog on September 30, 2026. The same entry set the date on which the model retires from the Claude API: November 30, 2026. Deprecation came first, with the announcement, and retirement follows two months later. The entry was filed under the API account type, and the retirement date that it gives applies to the Claude API.